The Docker Compose stack for self-hosted Claude Managed Agents publishes port 8400, the server's API port, on the Docker host's loopback address, `127.0.0.1`. Run it on Docker Engine 28.3.3 or later. With some earlier releases, a port published on loopback can be reached by machines on the host's local network. When you do want the port on a different address, set `CMA_PUBLISH_ADDRESS` in `.env`.